**Q: An MCP server sent me `"cacheScope": "private"`. I take it that means I'm not allowed to cache the discovery result at all?**

Caching is still allowed; sharing is what's restricted. In Model Context Protocol (MCP) version 2026-07-28, `cacheScope` on the `DiscoverResult` (the reply to `server/discover`) set to `"private"` means the response MAY be stored and reused, but only inside the authorization context in which it was obtained. Caches MUST NOT be shared across authorization contexts. As a concrete case, a different access token calls for a different cache, so a result fetched with one token cannot be served to a request that uses another. If your client juggles two tokens, keep their cached discovery results separate.